**I'm writing a dashboard that only displays Claude Enterprise spend limits, and a second job that approves increase requests. Do they need the same access, and can I mint the key myself?**

Both need an Enterprise Admin API key, but the scopes differ. On the Spend Limits API, the HTTP method decides the scope:

- `GET` endpoints need `read:spend_limits`.
- `POST` and `DELETE` endpoints need `write:spend_limits`.

The display-only dashboard can run on `read:spend_limits`. The approval job calls a `POST` endpoint, so it needs `write:spend_limits`, plus the read scope if it lists pending requests first. The key comes from your organization's primary owner, who creates it in claude.ai and selects its scopes. Unless that is you, tell them which scopes each job requires.